Short-term and long-term are the two types of bearer token (Amazon Bedrock API key) for calling Claude in Amazon Bedrock on `bedrock-mantle`, and they expire by different rules. The short-term type lives for up to 12 hours, but it ends sooner if the AWS session that generated it ends first. The long-term type is valid until its expiration date, and one created with no expiration date never expires. AWS recommends long-term tokens only for exploration.